**Waiting for a batch to finish before reading results**

To read batch answers only after processing is done, poll first and fetch results second. The Claude Cookbook's October 8, 2024 tutorial on the Message Batches API follows this order with the Anthropic Python SDK's beta namespace. It retrieves the batch repeatedly, checks that `processing_status` equals `"ended"`, and then loops over the individual results. The polling step is wrapped in a helper called `monitor_batch`, and the result loop in one called `process_results`. In this condensed form, `complex_batch_id` holds the ID returned when the batch was created.

```python
import time
import anthropic

client = anthropic.Anthropic()

def monitor_batch(batch_id, polling_interval=5):
    while True:
        batch = client.beta.messages.batches.retrieve(batch_id)
        print(f"Status: {batch.processing_status}")
        if batch.processing_status == "ended":
            return batch
        time.sleep(polling_interval)

def process_results(batch_id):
    for result in client.beta.messages.batches.results(batch_id):
        print(result.custom_id, result.result.type)

batch_status = monitor_batch(complex_batch_id)
if batch_status.processing_status == "ended":
    process_results(batch_status.id)
```